`/v1/compliance/*` endpoints in Anthropic's Compliance API all draw on one allowance of 600 requests per minute per parent organization. Every key and every linked organization under that parent spends from the same allowance. Among the endpoints for retrieving session transcripts, the remote session endpoints have a second request budget in addition to the shared one, while the local session endpoints have no such extra budget.